Some invoices in a bookkeeping tool come back half reconciled. The Rust worker stops listening the first time the agent goes quiet, and the affected runs are those where a step needed input from the worker's side.

Going quiet corresponds to the `SessionStatusIdle` event in Claude Managed Agents (beta), and not every such event ends the loop. The event's `stop_reason` tells the cases apart. When `idle.stop_reason.kind()` is `"requires_action"`, the loop keeps reading; for any other value it exits. A `SessionStatusTerminated` event always ends the loop. These Rust SDK arms go in the `match` over events from `events.stream(&session.id)`:

```rust
// Event = BetaManagedAgentsStreamSessionEvents
Event::SessionStatusIdle(idle) => {
    if idle.stop_reason.kind() != "requires_action" {
        println!("Stopped: {}", idle.stop_reason.kind());
        break;
    }
}
Event::SessionStatusTerminated(_) => break,
```

Other arms of the same loop answer the tool calls that are paused for approval and run custom tools.